A pottery studio's kiln-scheduling agent stopped answering on the day its developer put a small hand-written relay in front of the model service. The relay returns an error for any request body key that isn't on its short list.

The agent runs on self-hosted Claude Managed Agents, where you operate the server, its database, and the sandboxes. That server adds a field, `metadata.user_id`, to the request body of model calls bound for the Claude API, for Microsoft Foundry, or for a model gateway that accepts the same requests as the Claude API. A proxy or gateway of your own on any of those paths must accept the field. Rejecting it makes every model call fail, which explains why the agent went completely silent.

The repair belongs in the relay: add `metadata.user_id` to the body fields that it accepts.